Pausing an ad, enabling an ad set or a whole campaign, or setting a budget, a bid or the targeting are changes that an advertiser can make from Claude. Windsor.ai claims these controls for its paid social plugin in the Claude marketplace. That plugin, which works through Windsor.ai, is named Windsor.ai for Social Ads.